In a shed on an orchard sits an old computer that reads soil sensors and has Claude write a morning irrigation report. Nobody has touched its Python installation in years. The consultant who maintains it wants to bring the Anthropic Python SDK from 0.x up to 1.x and wonders whether the machine can take it.

The interpreter is the first thing to check, because version 1.x of the Anthropic Python SDK has a new minimum Python version. An installation that was accepted by a 0.x release is not guaranteed to meet it. The required version is written in the SDK's upgrade guide:

```
https://github.com/anthropics/anthropic-sdk-python/blob/main/MIGRATION.md
```

The consultant compares that number with the Python version on the orchard machine. If the machine falls short, Python gets upgraded first and the SDK second. The same guide lists the breaking changes and the upgrade command.